While building an internal dashboard for a travel booking site, a developer counts entries in two places and finds one more in the signed log than on the Compliance API Activity Feed. Is an event being hidden?

No. The Access Transparency transparency log (beta) is written first, and the feed serves the event afterward. An entry can therefore show up in the log for a brief time before its event is listed on the feed, and that gap does not count as a discrepancy.

The log is also no shortcut to earlier notice. An event is added only when it has become eligible to be served, so the log never exposes it early. The dashboard should expect Access Transparency events on the Activity Feed within 2 business days of the access.